# "Before Claude" and "After Claude" in the Sample Productivity Report

The sample Claude Code Productivity Report, stored as `sample-report-output.md` in Anthropic's claude-code-monitoring-guide repository, sets two periods of team performance side by side under the labels "Before Claude" and "After Claude." The values below are sample data that illustrate the format, not measured outcomes for a real team.

| Measure | Before Claude | After Claude | Change shown |
|---|---|---|---|
| Average feature implementation time (days) | 4.2 | 3.1 | none given |
| Commits per week | 8.2 | 9.6 | +17.1% |
| Review cycles | 2.4 | 2.1 | -12.5% |
| Merge time | 7.5 hrs | 6.3 hrs | -16.0% |
| PR size | 165 LOC | 145 LOC | -12.1% |

PR stands for pull request, and LOC stands for lines of code. Feature implementation time has its own chart under "Team Velocity" and carries no percentage. The other four measures share a "Productivity Comparison" chart that includes an "Improvement" group of percentages.

Both charts sit inside the report's Linear integration part, which relies on the Linear MCP integration, the connection Claude Code used to analyze the team's Linear issues. The rest of that part describes the reporting period without a before-and-after contrast. It counts issues completed, issues created and development issues in progress, gives a completion ratio and an average issue age, and sorts active tickets by priority.

That part is one of seven in the one-week report. An executive summary and usage metrics precede it. Cost analysis, actionable insights, recommendations and a session duration distribution follow it. The charts throughout are written in Mermaid.